**Troubleshooting: a per-user attribute has no effect in the Claude Office add-in**

An admin has written an extension attribute (a per-user config value on an Entra user) with the `claude-for-msft-365-install` plugin's `update-user-attrs` command, and the add-in behaves as though nothing was set. Four checks apply.

*Is the value on the user?* This query shows every extension attribute without needing the exact key names. It uses Microsoft Graph's `/beta/` endpoint and filters with `jq`:

```bash
az rest --method GET --uri "https://graph.microsoft.com/beta/users/<upn>" | jq 'to_entries | map(select(.key | startswith("extension"))) | from_entries'
```

*Does the manifest contain `entra_sso=1`?* If it doesn't, the add-in obtains no Entra token and the attributes go unread. The failure is silent.

*Whose Entra app issues the token?* With a bring-your-own app, configured through `graph_client_id`, the token comes from the customer's app, and attributes named `extension_c2995f31…_<key>` do nothing. One remedy is a bootstrap endpoint. The other is to register, for each key needed, a directory extension on the customer's app named exactly as the config key, add it as an ID-token optional claim so that it arrives as `extn.<key>`, and write it with that app's ID, without hyphens, in the `extension_…_<key>` name.

*How recent is the write?* The add-in takes these values from the user's ID token at NAA sign-in, and Azure's STS caches token claims. A new value can take up to an hour to show, so an add-in that looks unconfigured right after the PATCH reflects the cache and not a failure. The user should wait and retry. Quitting the Office app fully, not just closing the taskpane, forces a fresh NAA token on the next launch.